**I'm new to the On-Call Kit and slightly worried. If the weather routine fires every few minutes, what stops Claude from doing a full report each time?**

A cadence guard does. In Anthropic's On-Call Kit (anthropics/oncall-kit), the weather skill is the markdown instruction file that the opt-in weather routine runs, and its Phase 0 is the guard. It decides whether a scheduled firing does anything at all, so most firings exit after two reads. The routine text in `templates/routines.md` supplies the target gaps:

```
Its Phase 0
is the cadence guard — target gap {{10 min}} when a page-severity incident
is open, {{60 min}} when quiet — so most firings exit in two reads.
```

Both numbers are placeholders: 10 minutes while a page-severity incident is open, and 60 minutes when things are quiet.